**Runbook: four kinds of schema trouble, from quickest fix to escalation**

Use this runbook when a Claude API request that uses structured outputs fails because of its schema. Structured outputs holds Claude's response (JSON outputs) or a tool's input (strict tool use, `strict: true`) to a JSON schema that you supply.

**429 or 529 before Claude runs.** Wait and send the request again later. The API can return either status while it compiles a JSON output schema.

**400 that rejects the schema.** Edit the schema. Take out the unsupported features, along with any nonstandard keyword that the error message names. Most SDK helpers can transform a schema containing unsupported constraints, which may save the manual edit.

**`Schema is too complex for compilation.`, or a request that hits the complexity limits.** Work through these steps in order:

1. Cut the number of strict tools. Leave `strict: true` on the critical ones, where a schema violation does real damage, and let Claude's natural adherence handle the simpler ones.
2. Flatten what is nested. Deep object hierarchies with optional fields compound the complexity.
3. If many strict tools remain, consider dividing them among separate requests or subagents.

Requests to Claude 5.5 and earlier models have one more measure available: reducing the optional parameters.

**The schema is valid and the trouble persists.** Escalate to support at https://support.claude.com/en/articles/9015913-how-to-get-support and attach the schema definition.